**A vendor gave us a remote MCP server**

*Our ticketing vendor offers a remote MCP server. We call Claude through the Messages API. What's the shortest path to hooking them together?*

Use the MCP connector. It connects to remote Model Context Protocol (MCP) servers from the Messages API, and you don't need a separate MCP client to do it. The connector is grouped with Claude's server tools, which run on Anthropic's infrastructure with no handler code in your application.

Building your own MCP client is a different route, and the Model Context Protocol project has a guide for it at https://modelcontextprotocol.io/docs/develop/build-client. For a remote server like your vendor's, the connector lets you skip that work.